# Design note: status line for the repository debugging agent

**Goal.** Users watch the agent read files for minutes at a time. We want one line of status per step and no reasoning on screen. Claude's progress updates, short notes written between tool calls, fit that goal.

**API choice.** We build on the Messages API. Managed Agents was considered and ruled out for this feature: its agents lack a `thinking` field, which leaves no display setting to turn on. On the Messages API we set `thinking.display` to `"updates"` and send the `thinking-display-updates-2026-08-18` beta.

**Platform and model.** We call the Claude API today. Three other platforms support the beta on an identical list of models: Claude Models on Google Cloud (Anthropic managed), Claude Models on Google Cloud (Google managed), and Microsoft Foundry (hosted on Anthropic). That list has nine entries:

* Claude Fable 5.2, Claude Fable 5.1 and Claude Fable 5
* Claude Mythos 5.2 and Claude Mythos 5.1
* Claude Opus 5.6 and Claude Opus 5.5
* Claude Sonnet 5.6 and Claude Sonnet 5.5

We start on Claude Opus 5.5, and a move to any of those three platforms wouldn't force a model change for this feature.

**Cost.** The settings page will offer a toggle that hides the status line. It must not be labeled as a saving. Updates that Claude Opus 5.5 writes are charged as output tokens for their entire length, displayed or hidden.

**Data handling.** For reference, progress updates are eligible for zero data retention. The applicable endpoint is `/v1/messages` with `thinking`, and restrictions apply to Covered Models.